**A coworker says `anthropic.Anthropic()` with empty parentheses is enough for our SPIRE pods. How would the Python SDK know who we are?**

It reads the environment. Have spiffe-helper write the JWT-SVID, SPIRE's signed token for your workload, to a path such as `/var/run/secrets/anthropic.com/token`, and set `ANTHROPIC_IDENTITY_TOKEN_FILE` to that path. Also set `ANTHROPIC_FEDERATION_RULE_ID`, `ANTHROPIC_ORGANIZATION_ID`, `ANTHROPIC_SERVICE_ACCOUNT_ID` and `ANTHROPIC_WORKSPACE_ID`.

```python
import anthropic

client = anthropic.Anthropic()

message = client.messages.create(
    model="claude-opus-5-6",
    max_tokens=1024,
    messages=[{"role": "user", "content": "Summarize SPIFFE in one line."}],
)
```

Rotation needs no extra code. On every token exchange the Anthropic Python SDK reads the file again, so it always presents the most recently rotated SVID.